**Exit code `1` after pairing a flag with the wrong method**

A run of the MCP Inspector CLI client with `--cursor abc --method tools/list` exits with `1`, because `tools/list` does not take `--cursor`. The usage error lists the methods that do accept the flag. Had the flag been dropped quietly, the command would have returned the first page on every run. The same rule covers `--log-level`, `--event-name`, `--uri`, `--tool-name` and the other method-specific flags.